Three threads are reading contracts, and one calls a custom tool that your client runs. In Claude Managed Agents (beta), where a workflow run spreads an agent-written program across session threads, the session can stay `running` while that thread waits for you. It turns `idle` with `requires_action` when no thread is working and one still waits on your client. A client that looks only for that idle can leave the thread waiting, so trigger your answer on the arrival of `agent.custom_tool_use`.